**Briefing: the security policy of claude-code-playground**

*Subject.* SECURITY.md is the security policy of anthropics/claude-code-playground, a GitHub repository in which Anthropic's DevRel team shares Claude Code setups, skills and demos.

*Status of the repository.* The policy opens by saying what the repository holds and on what terms. It contains sample code, demos and configuration examples, and these come as-is and without support. In the policy's words, "It is not an official Anthropic product."

*Anthropic's stated priority.* The same short document that disclaims support also sets out Anthropic's position on security. It says: "The security of our systems and user data is Anthropic's top priority." This is Anthropic's own statement about itself, and it refers to the company's systems and user data.

*Attitude toward researchers.* Anthropic says in the policy that it appreciates the work of security researchers who act in good faith in identifying and reporting potential vulnerabilities. The appreciation is expressed with that qualifier: it is addressed to researchers acting in good faith.

*Where reports go.* HackerOne is where Anthropic's security program is managed, the policy explains. A person who has validated a vulnerability is asked to send it through HackerOne's submission form rather than describe it in a public issue.

*Summary.* The examples in claude-code-playground are unsupported and unofficial, and the repository still names a reporting channel for validated vulnerabilities, which is the HackerOne form used by Anthropic's security program.